Leila is an Owner of two GitHub organizations, a choir's and a cycling club's, and each has a Model Context Protocol (MCP) server to publish. She created one narrowly scoped token for the choir and reused it for the club, where it gave her no access to the club's namespace.

Her token is a fine-grained GitHub Personal Access Token (PAT). That kind of token is bound to a single resource owner, so it can only see the organization it was created for. When she logs in to the official MCP Registry with it, the cycling club stays invisible.

Leila needs a token that can read her role in the club, such as a fine-grained PAT created for that organization with Organization permissions → Members → Read-only. She passes it with `mcp-publisher login github --token <YOUR_TOKEN>`. The MCP Registry is currently in preview.